**Getting account data ready for a client review meeting**

An advisor who is about to sit down with a wealth-management client needs to know how the portfolio performed, how it is allocated, what to discuss and what to do next. Anthropic's anthropics/financial-services GitHub repository covers this preparation with a skill that condenses account data into a short, meeting-ready package: performance summary, allocation analysis, talking points and action items. That skill is named `client-review`, and it ships inside the meeting-prep-agent plugin.